Plugins can be missing from every Cowork (local mode) task on a managed computer because Claude Desktop has stopped handing them over. One setting with that effect is `disableSideloadFlags`, a key in Claude Code's managed settings rather than in the Claude Desktop policy. An administrator who deploys it for terminal users should expect Cowork tasks on that computer to run without plugins, unless `requireCoworkFullVmSandbox` is `true`, which keeps tasks from reading the computer's managed settings.